Nadia, a platform engineer, lets Claude Code run her team's `deploy.sh` during automated sessions. She wants at most two deployments per session, and asking for that in the prompt feels too soft.

`CLAUDE_CODE_SCRIPT_CAPS` limits how often specific scripts may be invoked per session. It works when `CLAUDE_CODE_SUBPROCESS_ENV_SCRUB` is set. The value is a JSON object whose keys are substrings matched against the command text and whose values are integer call limits:

```bash
export CLAUDE_CODE_SCRIPT_CAPS='{"deploy.sh": 2}'
```

With this, `deploy.sh` can be called twice at most. Since matching is by substring, a shell-expansion trick like `./scripts/deploy.sh $(evil)` still counts against the cap. Claude Code does not detect runtime fan-out through `xargs` or `find -exec`, however, so Nadia should treat the cap as a defense-in-depth control, one layer among several.